Only three Anthropic SDKs place the request ID of a successful Claude API call directly on the top-level response object. Rust offers `request_id()`, and TypeScript and Python offer `_request_id`. In Ruby, middleware supplies the ID along with any other response header. The four remaining languages reach it through a raw-response accessor: `->raw` in PHP, `.withRawResponse()` in Java, `WithRawResponse` in C#, and `option.WithResponseInto()` in Go.